Claude Managed Agents, a beta product that uses the `managed-agents-2026-04-01` beta header, runs your agent in Anthropic's infrastructure. The Claude Agent SDK works with the same building blocks (agents, tools, and sessions) but executes them in a process that you operate. Because the concepts carry over, most of the work in moving from the SDK to Managed Agents is translation: SDK configuration objects get mapped to their equivalents on the API side. On Amazon Bedrock, parts of the migration guidance do not apply as written, so consult the Bedrock-specific Managed Agents guidance first.